Halfway through testing speed-ups for a product catalogue translator on the Claude API, a developer doubles the number of parallel requests in his test harness to finish before lunch. Early and late timings now come from different conditions.

A measured latency search, the staged comparison of many changes on an eval, fixes total concurrency for the whole search. The figure is settled alongside the decision rules, before the first comparison, and left alone afterwards.

One case is handled differently. The translator also runs as a nightly job, and he wonders whether more parallel requests, or more products packed into each request, would finish it sooner. There concurrency or items per request is itself the lever, meaning the change under test. For such a lever he times the whole job at production's concurrency instead.